# Decision Guide: When Plant Memory Is Missing in Claude for Manufacturing

Claude for Manufacturing normally keeps a plant's memory on private artifact pages. Its shared rules file, `shared/replies.md`, tells skills what to do when a page is absent, ambiguous or out of reach.

**Is there no setup page and no file at `profile_path`?** The skill reads an older profile: the `## Plant context` block in `CLAUDE.local.md` (Claude Code) or in the project's memory (Cowork).

**Are there several `Plant setup:` pages and no company named?** The skill asks which plant before reading any of them, and never combines two companies' open work.

**Does open work need a home although no setup page exists?** The skill creates the `Open work: <company>` page anyway, titled from the company the person names. If none is named, it asks; the title is never "unnamed plant".

**Where are the open-work blocks?** For `## Dashboards`, `## Open inquiries` and `## Sourcing events`, the search order is fixed:

1. The Open work page, brought in with `install --kind work`, with the blocks at `work_path`.
2. An older block in `CLAUDE.local.md` or Cowork project memory, which is moved to the page on the skill's next write.
3. A table the person pastes; a send history is never reconstructed.
4. If nothing turns up, the skill asks.

**Are the artifact tools missing, or was a call refused?** For the profile and rates, the skill uses the files as printed and says nothing about a page. For open work, it writes the blocks to `CLAUDE.local.md` at the workspace root (Claude Code) and the files to `plant-setup/open-work/` beside the task, and states once that they last only as long as that folder. In a git repository where `CLAUDE.local.md` is not ignored, it adds the file to `.gitignore` and says so. The export folder, shared or synced folders and committed files are never used.